"Where do I see the computers my account is signed in on?" asked Tomás, a high-school chemistry teacher, after opening several menus in Claude without finding such a list.

The list he wants is Claude's Active sessions section, which shows each device and browser currently logged in to his account. Reaching it takes three steps:

1. Click the profile icon in the bottom-left corner.
2. Go to Settings > Account.
3. Scroll down to Active sessions.

If Tomás scrolls through the Account page and sees no heading with that name, he is probably on the updated Settings layout. There, the same section carries the title "Where you're logged in."